**Q: I keep seeing Kepler described as a finance AI company, but a colleague told me the underlying platform isn't really tied to finance and that they picked it first on purpose. Is she right?**

She is. Kepler's platform is domain-agnostic by design, meaning it isn't built for only one industry. According to Anthropic's April 30, 2026 article on the company, the Kepler team began with finance deliberately because it is one of the most demanding environments for AI. Four things make it hard: dense data, overloaded terminology, complex calculations and zero tolerance for error. Overloaded terminology covers cases such as one term carrying two different meanings. Kepler Finance, which pairs Claude as the reasoning and interpretation layer with Kepler's deterministic infrastructure, is the company's first product on that platform.